`directory` and `file` are the local source types for a Claude Code plugin marketplace, the catalog that plugins are installed from. When one of them is given a relative path, Claude Code resolves that path against the repository's main checkout. Running Claude Code from a git worktree doesn't change this: the path continues to point at the main checkout, so every worktree uses one marketplace location.